# Zoom RTMS compared: meetings, webinars and Video SDK sessions

Zoom RTMS streams media to an app after a signed handshake. The inputs to that signature depend on the Zoom product. The comparison below comes from the RTMS troubleshooting guide of the partner-built Zoom plugin in Anthropic's knowledge-work-plugins repository.

| Product | Identifier in the payload | Signing notes |
|---|---|---|
| Meeting | `meeting_uuid` | The message has the form `"clientId,meetingUuid,streamId"` |
| Webinar | `meeting_uuid`, not `webinar_uuid` | The signature is identical to the meeting signature |
| Video SDK | `session_id`, not `meeting_uuid` | The SDK Key acts as `clientId` and the SDK Secret as `clientSecret` |

Video SDK sessions differ most. Validation fails if the app signs with its OAuth Client ID and Secret or with `meeting_uuid`. The correct form is `HMAC-SHA256(sdkSecret, "sdkKey,sessionId,streamId")`. To serve meetings and Video SDK sessions from one code path, the guide selects whichever identifier is present:

```javascript
const idValue = payload.meeting_uuid || payload.session_id;
const signature = generateSignature(clientId, idValue, streamId, clientSecret);
```

Webinars share the signature, connection flow and protocol of meetings, and their differences lie in what is delivered and when. The guide confirms audio and video streams only for panelists. Attendees are view-only participants whose streams may not be available individually, so it advises designing for panelist streams alone. Practice sessions are not documented for RTMS support, and events are expected once the webinar goes live to attendees. Q&A and Polls data are not exposed through RTMS.